**Q: I want to automate admin work for our Claude Enterprise org. What credential do I need, and does it unlock everything?**

You need an Enterprise Admin API key, and what it can do is set by its scopes. This key manages a Claude Enterprise organization, the kind used for Claude apps such as claude.ai, through the APIs that its scopes cover. Having a key is therefore not the same as having access to every API.

Before creating one, list the APIs your automation will call and make sure the key's scopes cover them. Note also that it is a different key type from the Console Admin API key, which manages a Claude Console organization, the kind used for building with the Claude API.